**I can't work out which `rmcp` module each type lives in. What do the imports look like for a stdio client?**

The Rust Model Context Protocol (MCP) client tutorial (docs version 2026-07-28, using `rmcp` 3.4) draws on three modules of the SDK crate:

```rust
use rmcp::model::{
    CallToolRequestParams, CallToolResult, ClientCapabilities, ClientConfig, Implementation,
    ProtocolVersion, Tool as McpTool,
};
use rmcp::service::{ClientLifecycleMode, ClientServiceExt, RoleClient, RunningService};
use rmcp::transport::TokioChildProcess;
```

From `rmcp::model` come `CallToolRequestParams`, `CallToolResult`, `ClientCapabilities`, `ClientConfig`, `Implementation`, `ProtocolVersion` and `Tool`, the last one aliased to `McpTool`. The `rmcp::service` module provides `ClientLifecycleMode`, `ClientServiceExt`, `RoleClient` and `RunningService`. `TokioChildProcess` is the one import from `rmcp::transport`. These lines go at the top of `src/main.rs`.